# Questions and answers: counting correctly with Claude Code's OpenTelemetry events

**Does the number of `claude_code.tool_result` events equal the number of tool calls Claude attempted?**
No. Claude Code logs that event when a tool finishes executing and skips it when the call was rejected. The tool decision event covers rejections.

**Is `request_id` unique across `claude_code.assistant_response` events?**
Not always. An event with a `tool_use_id` (Claude Code v2.1.332 or later, received only while response text is included) records a message Claude sent to the user through a tool. Its `request_id` identifies the API response that held the call. If that response also contained text, the text-reply event carries the same `request_id`.

**Why do per-prompt totals inflate after a join on `prompt.id`?**
A `claude_code.user_prompt` event whose `delivery.mode` is `mid_turn` (v2.1.324 or later) records a prompt taken from the queue during a turn, and it carries that turn's `prompt.id`. Each such event makes the join repeat the turn's rows. Restrict the join to `user_prompt` events with no `delivery.mode` attribute.

**How should the size of replies be measured?**
Use `response_length`, the length of the response text in characters. The `response` attribute is a poor basis: its value is `<REDACTED>` by default, and included text is truncated at the content limit, 60 KB by default.

**How is the reply text turned on?**

```bash
export OTEL_LOG_ASSISTANT_RESPONSES=1
```

When that variable is unset, `OTEL_LOG_USER_PROMPTS` controls response text instead.